A pottery studio's kiln-booking agent stores its certificate in a Kubernetes Secret whose entries are called `server.pem` and `server-key.pem`. The developer hopes a chart setting can point at those entry names.

The entry names are fixed. When the Anthropic Helm chart for MCP tunnels on Claude Platform (research preview) runs in manual mode (`setup.enabled: false`), it looks for `tunnel-token` inside the token Secret and for `tls.crt` and `tls.key` inside the server certificate Secret. What he may choose is the name of each Secret:

```yaml
external:
  tunnelTokenSecretName: kiln-token   # must contain key: tunnel-token
  serverCertSecretName: kiln-cert     # must contain keys: tls.crt, tls.key
```

So he recreates the certificate Secret under the required keys, keeping whatever Secret name suits the studio:

```bash
kubectl -n mcp-tunnel create secret generic kiln-cert \
  --from-file=tls.crt=data/tls.crt \
  --from-file=tls.key=data/tls.key
```